# Code review: a shell script that calls Claude Code

A teammate submitted this script, which asks Claude Code a question and then clears local data while logging everything.

```bash
PROMPT=$(cat prompt.txt)
claude --print "$PROMPT"
claude purge > purge.log 2>&1
```

**Line 2: the prompt is passed correctly, but keep it that way.** The `--print` mode of Claude Code needs its input from stdin or from a prompt argument, and this line uses the argument. If a later edit drops `"$PROMPT"` and pipes nothing in, the run stops with `Input must be provided either through stdin or as a prompt argument when using --print`.

**Line 1: nothing checks what the file holds.** Claude Code rejects input made only of whitespace. The two messages for that case are `Error: Input contained only whitespace` and `Blank prompt — the message was only whitespace, so nothing was sent to the model.` A guard before the call catches it earlier:

```bash
if ! grep -q '[^[:space:]]' prompt.txt; then
  echo "prompt.txt is blank" >&2
  exit 1
fi
```

**Line 3: both output streams are redirected.** `> purge.log 2>&1` sends stdout and stderr to a file, which leaves `claude purge` no way to display a prompt. The matching error is `Claude Code can't show a prompt here: stdout and stderr are both piped or redirected`. Piping something into the command while still redirecting stdout has its own error: `Claude Code can't prompt here: stdin and stdout are both piped or redirected`.

**Requested change:** add the guard, remove line 3 from the script, and run `claude purge` by hand in a terminal without pipes or redirects.